**When Claude Code heads in the wrong direction**

Even in a heavily configured project, Claude can start toward something you didn't ask for, and no amount of configuration substitutes for stepping in yourself. The advised habit in Claude Code is to stay with the session through its opening minute instead of looking away after sending the prompt. If you see the work drifting, interrupt right then. The key for that interruption is `Esc`.